`SFSafariViewController` is the iOS example that the Model Context Protocol (MCP) 2026-07-28 specification gives of a suitable way to open a URL mode elicitation link, while `WkWebView` is given as unsuitable. URL mode elicitation is a server request that directs the user to an external URL. The underlying requirement is that an MCP client MUST open the server-provided URL in a secure manner that does not enable the client or the LLM to inspect the page content or the user's inputs.